**We're cleaning up old groups in Claude Enterprise and I'm nervous. If I delete one through the Admin API, does everyone in it get kicked out of the organization?**

Nobody is removed from their organization. After `DELETE /v1/organizations/rbac_groups/{rbac_group_id}`, the people who were in the group are still members of their organizations. Two things do change for them. They lose the permissions of the roles attached to that group, and if the group had a spend limit, that limit stops applying to them.

Before deleting, you can see who is affected by calling `GET /v1/organizations/rbac_groups/{rbac_group_id}/members`, and the group's `role_ids` array shows which roles are attached. The delete request needs an Enterprise Admin API key with the `write:rbac_groups` scope.